**Why a saved conversation can be on the device but absent from the list**

A conversation started in Word is not listed in Excel, and one started under another organization or user is not listed for the current session. This holds even when the installs involved keep their data in the same browser storage. The cause is the way Claude for M365 keys chat history: user identity, organization, and originating Office app are recorded with each conversation, and a mismatch on any one of them keeps it out of the list.